Custom cake orders reach a bakery as free-form messages, and a script asks the Claude API to pull out flavor, size and pickup date. Replies tend to open with a friendly sentence before the data, so the developer maintains fragile parsing code to find where the data starts.

Structured outputs on the Claude API suit exactly this: a free-text answer that would come with a preamble or need parsing. The developer supplies a schema, and the output shape is enforced.

There is a latency cost to know about. A new or changed schema pays a one-time wait while it compiles. The compiled schema then stays cached only for a while after its last use, so an order arriving after a long quiet stretch can wait for compilation again. The Structured Outputs documentation has the parameters and limits to check first.